"The contract is silent on assignment" and "the assignment clause is ambiguous" call for very different handling by a deal team, yet a single blank spreadsheet cell would make them look the same. That is the reason given in Anthropic's claude-for-legal repository for not merging the outcomes. The corporate-legal plugin's tabular-review skill treats each kind of missing answer as its own piece of information, recorded as `not_present`, `unclear` or `needs_review`.